Marcus has built many integrations in which his own code decides exactly what text reaches the model. Now his manager wants an agent that browses supplier websites and reads the screen, and Marcus wonders whether the security picture changes.

It does. Anthropic's May 2026 article "Best practices for computer and browser use with Claude" says computer use agents interact with untrusted content by design. Every screenshot, webpage or application UI the model processes could contain adversarial instructions that try to hijack the agent's behavior. These can take the form of hidden text, manipulated images, deceptive UI elements or social engineering attempts.

Anthropic describes this attack surface as fundamentally different from a typical API integration, where the developer controls the inputs. With computer use, the inputs are the open internet and whatever software the agent is navigating. Marcus should therefore regard each supplier page as a possible carrier of such instructions.